The week-ahead prompt for Claude Cowork asks Claude to gather context and draft agendas for next week's meetings in one document:

```
Look at my calendar for next week. For each meeting, pull the context: the last time we met, related Slack threads, attached or mentioned docs, and open items I owe them. Draft a one-paragraph agenda for each and flag the three I most need to prep for. Write it all to a single week-ahead doc for Sunday night.
```

It is run with a Week-of-<date> working folder selected, and it works with or without the Productivity plugin.